Many engineers were requesting Claude Code before their employer had rolled it out, and when they were free to select their own tools, that is what they chose. The freedom came only after the bank's AI guardrails were in place. The bank is South Africa's Capitec, whose Group CIO, Andrew Baker, judged Anthropic "way ahead" from a software development perspective and said that using Claude "wasn't even a decision."